Whether Claude's PR Steward starts by itself, starts on drafts too, waits to be asked, or never starts is chosen separately for each repository. Those four behaviors correspond to **On**, **On (including drafts)**, **Manual (@claude steward)**, and **Off**. An Owner or a Claude Ship Admin picks one by going to **Organization settings > Claude Ship**, clicking **Edit** next to the repository, and opening the **Steward** menu in the dialog.